A finance student has worked out three subtotals for a case-study company: money from running the business, from buying equipment, and from lenders and shareholders. She can't see how they become the year-end bank figure.

The formula reference of the 3-statement-model skill, part of Anthropic's anthropics/financial-services repository, closes the cash flow statement with that step:

```
Net Change in Cash = CFO + CFI + CFF
Beginning Cash
+ Net Change in Cash
= Ending Cash (LINK TO: BS Cash)
```

CFO is cash from operations, CFI is cash from investing and CFF is cash from financing. Their sum is the Net Change in Cash. Adding it to Beginning Cash gives Ending Cash, which links to the Cash line on the balance sheet (BS). The balance sheet structure shows the same link from the other side, listing its first asset as `Cash (from CF ending cash)`.